**Can Claude pick up one lawyer's personal writing style, or are Skills only good for checklists?**

Skills can carry a writing style as well. A Skill is a file of instructions, scripts and resources that Claude loads when it is relevant to a task. Mark Pike, Associate General Counsel and a product lawyer at Anthropic, used Skills in two ways, according to Anthropic's December 8, 2025 article on its legal team. The first was workflow consistency, such as a marketing review skill holding the legal team's guidance. The second was voice and writing style: he had Claude analyze ten of his recent memos to learn his formatting preferences and what he typically includes in a product legal brief.